**Streaming features in Ruby SDK 1.2.0 to 1.4.0**

Streaming helpers were added to the Anthropic Ruby SDK in version 1.2.0 (2025-07-18). Version 1.3.0 (2025-07-28) added a beta stream implementation, plus an example of fine-grained tool streaming. Version 1.4.0 (2025-08-05) updated the streaming error message so that it said 'required' where it had previously said 'recommended'.